To keep plugins current in local Code sessions of Claude Desktop on third-party (3P), let devices reach every plugin marketplace whose auto-update is on, along with the places its plugins are fetched from, for example `github.com`. From Claude Desktop 20.3155.0, or from 19.39161.0 where the Enterprise Admin Console is used, the requirement extends to an SSH host, for the plugins installed there. These firewall openings are what automatic plugin updates depend on, and they may be missing from the **Egress** list that the app exports.